A freight broker runs a shipment-tracking tool server inside its Kubernetes cluster and reaches it from Claude Enterprise. The platform engineer routed outbound traffic through the company's HTTP proxy last week, yet the pods are still allowed to reach Anthropic without it.

This is an unfinished egress policy on an MCP tunnel stack installed with Helm. On a running stack, adding the forward proxy under `mcpServers` in the chart's egress policy (its rules for outbound traffic) is only the first change. A second change removes the pods' direct route to Anthropic.

After the tunnel client's `doctor` check shows that each pod uses the forward proxy, the engineer edits `values.yaml`. She gives `networkPolicy.egress.anthropic` the forward proxy's IP ranges and port, removes only the forward proxy from `networkPolicy.egress.mcpServers`, and applies the change to the running stack.